Five model families include versions that can go on calling tools and replying to the user while a long job on another system is unfinished. Haiku has one, `claude-haiku-5-5`. Sonnet has three: `claude-sonnet-5`, `claude-sonnet-5-5` and `claude-sonnet-5-6`. Fable has `claude-fable-5`, `claude-fable-5-1` and `claude-fable-5-2`, and Mythos has `claude-mythos-5`, `claude-mythos-5-1` and `claude-mythos-5-2`. Opus has four: `claude-opus-4-8`, `claude-opus-5`, `claude-opus-5-5` and `claude-opus-5-6`. What they share is support for async tools on the Messages API, which work on Claude Opus 4.8 and newer models and cause a 400 error on older ones.